Commuters asking a ferry operator's assistant "when is the last boat back?" get several paragraphs instead of a time. The assistant runs on Claude Opus 5 through the Claude API, and its developer has spent an afternoon turning the effort setting down, hoping the replies would shrink. Some did, and many didn't.

Effort is the wrong control for this problem. On Claude Opus 5, default user-facing responses can run long, and lowering the effort setting doesn't reliably shorten them. What fits is an explicit request for conciseness written into the prompt. For the ferry app, the developer could add wording such as:

```text
Keep answers short. Give the departure time and pier first, and add detail only if the rider asks for it.
```